**Q: New to this codebase. I wrote a test for the MEAI adapter in anthropic-sdk-csharp. Which class should hold it?**

Unless the case is specific to one flavour, it goes in `AnthropicClientExtensionsTestsBase`. The anthropic-sdk-csharp repository, home of Anthropic's official C# SDK, has two MEAI adapters, and tests placed in that shared base class run against both of them. The classes that derive from `AnthropicClientExtensionsTestsBase` are reserved for flavour-specific cases. The question to ask about your test is whether the behaviour it checks applies to both adapters. If it does, add it to the base class; if it applies to one flavour only, add it to that flavour's derived class.